The openshell-policy `ISSUES.md` in anthropics/claude-quickstarts numbers eight issues it found in NVIDIA OpenShell:

1. OCSF JSON is never written under the docker driver.
2. The log stream carries OCSF events as text only.
3. The policy advisor guide never reaches the workload.
4. Draft policies carry both `port` and `ports`, which the prover rejects.
5. `config preflight` passes a docker-driver TLS config that cannot start.
6. A crash-looping gateway leaves a container that blocks its next start.
7. Denied connections are refused, not answered with the documented 403.
8. Docker Desktop needs the gateway on the VM's host network, which is undocumented and a setup trap on macOS.